What should come back when Claude asks which notes exist? An independent bookshop's developer has the filenames in an array and is unsure whether to send sizes, a heading, or the parent folder.

Anthropic's example for the memory tool gives a model to follow. When Claude issues `view` on `/memories`, the application's `tool_result` block carries this `content` string:

```text
"Here're the files and directories up to 2 levels deep in /memories, excluding hidden items and node_modules:\n4.0K\t/memories\n1.5K\t/memories/customer_service_guidelines.xml\n2.0K\t/memories/refund_policies.xml"
```

A header sentence opens the string and describes the scope: two levels deep, with hidden items and `node_modules` left out. The first entry is the `/memories` directory itself, at 4.0K. The two files follow, at 1.5K and 2.0K. Each entry sits on its own line, with the size first, then a tab, then the full path. The bookshop's handler can build the same string from its own array.